Looking for which thread in a Claude project used how many tokens? That is under Usage in **Project settings**. The one-line goal, labeled **Initial goal**, sits with the project's memory files under Memory. To choose what new cloud threads (tasks run as cloud sessions) clone and where they run, go to the Environment section and set **Repositories in every thread** and **Cloud environment**. Projects, Claude's feature for coordinating related tasks as threads, are a public beta on Pro, Max, Ultra, Team, and Enterprise plans.